**Q: Now that Claude Code has skills, I'm planning to move everything out of CLAUDE.md. First up is our rule to always use TypeScript's strict mode. Good plan?**

Leave that rule in CLAUDE.md. The two mechanisms load differently. A CLAUDE.md file is loaded into every Claude Code conversation, while a skill (a `SKILL.md` file of task instructions) is loaded on demand, when it matches what you asked for. "Always use TypeScript's strict mode" has to hold no matter what the request is, so it needs the file that is present every time. The better candidates to move into skills are instructions tied to one task, such as a PR review checklist that only matters when you request a review.